The `study-plan` skill in the claude-for-legal Law Student plugin from Anthropic opens its workflow with the question "What are we building a plan for?" and offers three answers. For the bar exam, it reads the bar date from the student's practice profile and confirms it, or asks if no date was captured. For a specific law school exam or set of finals, it asks which class, what date and what format. For a general semester study cadence, it asks for the term-end date and uses that as the anchor.